**Q: I'm new to managing our Claude workspace and the role names confuse me. Who can change settings, who just adds people, and what do regular staff see?**

In a Claude Team or Enterprise organization, Owners are the ones who change organization settings, including those configured in the third phase of Claude Academy's nonprofit AI use policy tutorial. Admins manage membership: they invite and remove people, but those settings are off limits to them. Users are the staff who use Claude day to day, and a User sees only their own chats plus whatever colleagues share with them.

There's also a single Primary Owner per organization, who has all Owner abilities plus an organization-wide data export.